**`/etc/apt/keyrings/claude-code.asc`**

The file `/etc/apt/keyrings/claude-code.asc` holds the signing key for the Claude Code apt repository on Debian and Ubuntu. Creating it takes two commands, one to make the directory and one to download the key into it:

```bash
sudo install -d -m 0755 /etc/apt/keyrings
sudo curl -fsSL https://downloads.claude.ai/keys/claude-code.asc \
  -o /etc/apt/keyrings/claude-code.asc
```

The download uses `curl` and the later verification uses `gpg`, and a fresh system may include neither. Should either report `command not found`, run `sudo apt install curl gnupg` first.